**Task: agent translates `guide.md` and I collect the translated file. What should the flow look like, given that I mount the original?**

Treat the mounted file as input and have the agent save its result separately. Mounted files in Claude Managed Agents (beta) are read-only, so overwriting `/mnt/session/uploads/guide.md` isn't possible. Ask the agent to write the translation to something like `/mnt/session/outputs/guide_es.md`. The Files API then exposes it, scoped to that session. In Python:

```python
files = client.beta.files.list(
    scope_id="sesn_abc123",
    betas=["managed-agents-2026-04-01"],
)
for file in files:
    print(file.id, file.filename)
```

Pick the right ID and pass it to `client.files.download()`. If the translation is missing from the list, wait briefly and list again. Amazon Bedrock sessions get files without the Files API.